Running an Anthropic MCP tunnel on a single host in hardened form involves a non-root user, a read-only rootfs (root filesystem), `cap_drop: ALL` and `no-new-privileges`. A user who wants that setup is directed to the documentation titled "Deploy with Docker Compose". The quickstart Compose file stays minimal so that local testing is fast, and the referral to the hardened guide is written into the `/create-docker-mcp-tunnel` command of the mcp-tunnels plugin.